**I expected the meeting URL in `meeting_assistant_started` so I could group runs by meeting. All I see is `meeting_digest`. Where's the link?**

The `meeting_assistant_started` record does not carry the meeting link. What the Compliance API (GET `/v1/compliance/activities`) gives you is `meeting_digest`, a keyed hash of the meeting's code or ID. You can still group with it: for a given code or ID, the digest is identical on every record of your organization that carries it. The `meeting_assistant_stopped` activity has the same field with the same meaning, so starts and stops of the Claude Meetings assistant for one meeting code share a value. The field is optional and may be null, so some records can't be grouped this way.